A museum's lone programmer has defined a catalogue search tool for Claude and explained it in two words, "finds items". He asks whether a longer explanation is worth writing when the field can be left out.

Anthropic's beta Messages API reference says that a custom tool's `description` is optional but should be as detailed as possible. Its reasoning is that the more information the model has about what the tool is and how to use it, the better it will perform. Natural language can also reinforce important aspects of the tool's input JSON schema.

```json
{
  "name": "search_catalogue",
  "description": "Finds one object in the museum catalogue. Pass the accession number printed on the label, not the object's title.",
  "input_schema": {
    "type": "object",
    "properties": {"accession_number": {"type": "string"}},
    "required": ["accession_number"]
  }
}
```

Here the description restates in words what the `accession_number` field expects.